**Off limits in general, needed by one team**

Beatriz administers Slack tooling at a publishing house. She doesn't want Claude calling a certain stock-image site from most channels, but the design team's work depends on that site.

Claude Tag handles both wishes through blocked domains and scope. Agent Proxy, the network boundary between Claude's sandbox and everything else, blocks a request whose destination is a blocked domain that applies to the channel. The exception is a domain entry or connector at a narrower scope that allows the same destination.

Beatriz can list the site as a blocked domain broadly, then add a domain entry or a connector allowing it at a narrower scope covering the designers' work. Where nothing narrower allows the site, the proxy blocks the requests it receives. In an Anthropic-hosted environment, blocked domains don't apply to pages Claude opens with its built-in fetch tool.